**Our CI image has the `ant` CLI but no Python or Node. Is that enough to manage Claude federation?**

Yes. The CLI covers the three Workload Identity Federation (WIF) resources with `ant organization:service-accounts`, `ant organization:federation:issuers`, and `ant organization:federation:rules`.

Authentication works as it does in the Anthropic SDKs. The CLI sends the `org:admin` access token found in `ANTHROPIC_AUTH_TOKEN`, and in an automated workload it performs the federation exchange on its own, trading the job's identity token for an access token.

For jobs that run several `ant` commands, use a federation profile, which caches the access token. With flags or environment variables, each command exchanges again, and by default Anthropic accepts an identity token with a `jti` claim only once. GitHub Actions tokens carry that claim.